Vim visual mode (`v`) and visual-line mode (`V`) were added to Claude Code in version 2.1.118 (April 23, 2026), with selection, operators, and visual feedback. Version 2.1.119, also dated April 23, 2026, adjusted the Esc key in vim mode: pressing it in INSERT no longer pulled a queued message back into the input, and pressing Esc again interrupted.